The MCP (Model Context Protocol) TypeScript SDK has two major versions, according to Anthropic's mcp-builder skill, which says to pick one before writing code. Version 2, the package `@modelcontextprotocol/server`, is the current stable release and the one to use for new servers. Version 1, the package `@modelcontextprotocol/sdk`, receives bug and security fixes only. The skill says to use v1 only when the project's `package.json` already depends on `@modelcontextprotocol/sdk`.